**Q: Do I put my Zod object or Pydantic class straight into the `schema` field of the Claude Agent SDK's output format option?**

Convert it first. The `schema` key of the structured output option (`outputFormat` in TypeScript, `output_format` in Python) takes a JSON Schema object, and each library has a call that generates one.

In TypeScript, use `z.toJSONSchema` with the draft-07 target, since the SDK rejects schemas that declare a newer version and Zod defaults to draft 2020-12:

```typescript
const Plan = z.object({ summary: z.string() });
const outputFormat = {
  type: "json_schema",
  schema: z.toJSONSchema(Plan, { target: "draft-7" })
};
```

In Python, call `.model_json_schema()` on the Pydantic model:

```python
class Plan(BaseModel):
    summary: str

output_format = {"type": "json_schema", "schema": Plan.model_json_schema()}
```